**Anthropic refused our bucket when I saved the workspace. Easiest thing is to spin up a fresh bucket and connect that, right?**

Don't do that yet. When Anthropic refuses your Google Cloud Storage bucket on save in the Claude Console, contact your Anthropic account team before you connect another one for Enterprise Frontier Safeguards (EFS, in beta).

The Admin API has a matching rule. If the request that attaches your bucket to a workspace fails with `error.details.error_code` set to `storage_verification_failed`, do what `error.details.failed_checks` says, and contact your account team before you register another bucket. In both cases, the conversation with your account team comes before any replacement bucket.